**Worked example: testing a Lovable design with the TheySaid plugin for Claude**

Consider a designer who has built a checkout screen in Lovable and wants usability feedback on it. She has never used TheySaid, a Claude marketplace plugin for AI usability tests.

**1. Connect the plugin.** She adds TheySaid to Claude from its marketplace page. Having no TheySaid account is not an obstacle: sign-up and the creation of a workspace both take place inline, inside the plugin's OAuth authorization flow.

**2. Confirm that the target qualifies.** TheySaid launches tests against live URLs, Figma prototypes, or designs built in tools like v0, Bolt and Lovable. Her checkout screen falls in the last group.

**3. Set up and run the test.** She asks for a usability test in the chat. Among the plugin's tools, these five are named for design snapshots and for proposing, launching and relaunching tests:

```
prepare_design_snapshot
check_design_snapshot
propose_usability_test
launch_usability_test
relaunch_usability_test
```

**4. Follow progress and read the outcome.** Two further tools are named for a test's status and its results:

```
get_test_status
get_test_results
```

**5. Explore what came back.** Still in the same conversation, she can check the status of the test, explore its results and themes, and dig into individual responses. If she later has several projects in TheySaid, such as this Lovable design and a Figma prototype of an alternative screen, she can also compare across projects. TheySaid's listing says that all of this is possible "without ever leaving the conversation".